**Where a customer's name and free-form data are kept**

A platform that resells Claude access to a company represents it in the Claude API with a beta user profile whose `access_type` is `passthrough`. The company's name comes back in the profile's `name` field, which on any profile holds the entity's real-world name and reads `null` until the platform provides it. Free-form data attached to the profile has room for 16 key-value pairs at most, each key no longer than 64 characters and each value no longer than 512. The `BetaUserProfile` object returns those pairs as `metadata`.